After adding handling for declined requests, a developer of a recipe and meal-planning app sees the backend crash on perfectly ordinary conversations. The app runs on Claude Managed Agents, and its TypeScript handler reads `event.stop_details.type` on every `session.status_idle` event. The error says it cannot read a property of null.

That null is expected. In Claude Managed Agents, `stop_details` is `null` on every turn that wasn't refused, where a refusal means that a safety classifier declined the request. A normal meal plan therefore arrives with no object to read from.

Optional chaining removes the crash:

```typescript
const refused =
  event.stop_reason?.type === "refusal" ||
  event.stop_details?.type === "refusal";
```

The handler keeps the `stop_reason.type` test for a reason. A `null` in `stop_details` is what all unrefused turns show, but it doesn't prove that the turn went through, because `stop_reason.type` can be the only field that marks a refusal.